An operations engineer at an online tutoring platform finds a new file under `review-cases/` in an S3 bucket that the company holds for a school district client. He doesn't know who wrote it or whether it needs an answer.

It does. The client uses Claude through Amazon Bedrock with Enterprise Frontier Safeguards (EFS), which keeps retained prompts and responses in customer-controlled storage. When automated review spots possible misuse, a Case file arrives in that folder and lists the transcripts that were flagged. This is called a Safety Case.

The party holding the bucket handles it, which here is the tutoring platform. The work has two parts. First, a reviewer reads the listed transcripts and investigates. Second, the reviewer saves a response in the bucket at `review-responses/CASE_ID.json`, replacing `CASE_ID` with the Case's ID. The deadline is 7 calendar days from the Case's arrival.